**Q: Every listener file in the email-agent demo starts with the exact same type import, doesn't it?**

Not quite, because scheduled listeners differ. The listener-creator skill in the email-agent demo (Anthropic's claude-agent-sdk-demos repository) says listeners, the TypeScript files that react to email events, should always import their types from the correct location, `"../types"`. The usual line brings in three types, and the labeled event uses that same line. A scheduled listener, which is triggered by time, omits `Email` and imports only `ListenerConfig` and `ListenerContext`.

```typescript
import type { ListenerConfig, Email, ListenerContext } from "../types";

// For scheduled listeners:
import type { ListenerConfig, ListenerContext } from "../types";

// For labeled event:
import type { ListenerConfig, Email, ListenerContext } from "../types";
```